**Q: For the Observability Agent notebook in the Claude Agent SDK cookbook, I figure my GitHub token needs account permissions since the agent talks to GitHub. Is that so?**

No. Recipe 02 of the Claude Agent SDK recipes in Anthropic's claude-cookbooks repository, the Observability Agent, asks for a GitHub Personal Access Token of the "Fine-grained" type with default options, which means public repos and no account permissions. You create it at `https://github.com/settings/personal-access-tokens/new` and add it to your `.env` file:

```
GITHUB_TOKEN="<token>"
```

The recipe has one more requirement: Docker must be running on your machine. The setup instructions list the token and Docker as a step for people who plan to work through recipe 02.